An Admin, or a custom role that can manage members, gets only a read-only view of the controls that switch the new version of projects on or off and select the roles allowed to use it. On Claude Enterprise plans, those controls are on the Projects page of organization settings. A custom role that needs to change them must have Owner access (Manage), the beta permission that carries an Owner's admin permissions.